**Q: Our Claude Managed Agents setup gives every session its own self-hosted sandbox. We've just written our first custom tool. Where does the process that serves it live?**

Inside the sandbox. What you describe is the sandbox-per-session pattern of Claude Managed Agents (beta) self-hosted sandboxes, and in that pattern you serve custom tools by running the SDK worker within the sandbox.

The SDK worker is `EnvironmentWorker`, found in the Python, TypeScript and Go SDKs. It is the prebuilt worker to use here because the `ant` CLI worker cannot register a custom tool implementation. Once your tool is registered, the worker runs it in response to the agent's `agent.custom_tool_use` event and posts the `user.custom_tool_result`, with the access you configured for that sandbox.